Charm Industrial's carbon audits took three to six months under the traditional approach the carbon removal company used before adopting Claude. Anthropic's case study describes this as a significant bottleneck: work completed in January would not generate revenue until mid-year. Collecting and processing data by hand also increased the risk of delays in identifying errors, which made corrections difficult and costly.